Settings other than the `mcp` lists and `CMA_MCP__ALLOWED_HOSTNAMES` can also list the hosts of `wag` credentials or authorization servers. In a rollback of self-hosted Claude Managed Agents with workload authorization grants (beta), those hosts are kept out of the two named places. If a server then can't start because another setting still lists them, remove the hosts from that setting too, plus any entry that ends up empty.